**Finishing slash command arguments without retyping them**

Mateo, a data engineer, changes models and effort several times a day in Claude Code. He keeps a sticky note of the exact values because he mistypes them from memory.

The note became less necessary with Claude Code 2.1.335 (December 3, 2026), which added Tab completion for the arguments of six slash commands: `/model`, `/effort`, `/mcp`, `/advisor`, `/tui` and `/color`. Mateo types the command, begins the argument and presses Tab to complete it.

He should also learn the rule for the Enter key that came with it. In those six commands, and in the `/plugin` and `/config` menus, Enter runs what was typed unless he has arrowed to a row. When the entry he wants is one shown in the list, he moves to it with the arrow keys before pressing Enter.